**An editing workflow with a validation loop in an Agent Skill**

The "Editing workflow" example shows how an Agent Skill can write out a validation loop, the pattern in which the agent checks and repairs its work until a validator passes. Here the validator is a Python script run against the `output/` directory, and the last step blocks progress until it succeeds:

```markdown
## Editing workflow

1. Make your edits
2. Run validation: `python scripts/validate.py output/`
3. If validation fails:
   - Review the error message
   - Fix the issues
   - Run validation again
4. Only proceed when validation passes
```